**How to verify that your network path to Claude handles P-384**

P-384 is an elliptic curve, named `secp384r1` in TLS configuration. The certificates that serve `api.anthropic.com`, `platform.claude.com`, and `claude.ai` are moving to keys on this curve. For most clients nothing has to change, and the steps below show whether yours is an exception.

**Step 1: List what opens the connection.** Note each client that calls Claude, along with any proxy or gateway between it and the internet.

**Step 2: Drop certificate pins.** Remove any pin on a leaf certificate or an intermediate certificate.

**Step 3: Run the test.** Send a request to `https://code.claude.com/docs`, a site that uses P-384. Reuse the same client, proxy, and TLS settings as your Claude traffic, so that the result reflects your real setup.

**Step 4: Read the result.** A handshake failure with an error such as `wrong curve` calls for one of two fixes:

- Enable TLS 1.3. Prefer this option, since the Claude API will require TLS 1.3 in the future.
- Enable the `secp384r1` curve.

**Step 5: Apply the fix in the right place.** On a proxy or gateway, change the settings for outgoing connections. Either fix belongs on that side.

**Step 6: Add without removing.** Leave the TLS versions and curves that you already have enabled. Switching them off can break connections.

After the change, repeat step 3 over the same path.